Union types, optional parameters, nested objects, and the number of tools all feed into the compiled size of Claude structured outputs schemas, and their interaction can make that size disproportionately large. Oversized results lead to the 400 error `Schema is too complex for compilation.` Schemas that pass the explicit check on strict tools yet compile to very large results might also reach the 180-second compilation timeout. Reducing the schema's complexity fixes either one. Some rules and limits differ on Claude 5.5 and earlier models.